**Hosts that third-party Claude Desktop deployments added in v3.6556.1**

Sign-ins on Claude Console, the admin console and Claude.ai import involve `hcaptcha.com` and `*.hcaptcha.com`. MCP servers and plugin marketplaces delivered by a bootstrap server or the admin console have hosts of their own. Claude Desktop v3.6556.1 (2026-10-22) put all of these into the list that administrators of third-party deployments export from the Setup window, the firewall allowlist, so an older export should be replaced with a fresh one. Traffic to `releases.claude.com` may also be new. That release sent update checks there for devices whose `bootstrapUrl` is on `config.claude.com` and whose `bootstrapEnabled` is not off, and `updateViaUpdatesHost` being off does not prevent it.